**How should I forward messages from another system into the conversation?**

*My app relays notes from outside parties to Claude over the Messages API. We use async tools, so jobs are often still in flight. Right now each note goes in as its own `user` message, unchanged.*

Change two things. Have your code say where the relayed text came from, and stop sending it as a `user` message on its own. Async tools leave a call open, answered with `status: "running"`, until you send its late result, and relayed outside text can be taken for that result in the meantime. Even with both changes made, keep approvals and checks for risky steps such as deploys, refunds and payments in your own code.